**`CLAUDE_CODE_IDLE_COMPACT_MIN_TOKENS`**

`CLAUDE_CODE_IDLE_COMPACT_MIN_TOKENS` is a Claude Code environment variable that sets how many tokens a conversation's context must reach before idle compaction applies to it. Idle compaction summarizes a long conversation you've stepped away from. The default threshold is 200,000 tokens. Give the variable a positive whole number. The lowest threshold is `100000`, and any value below it is raised to `100000`.